**Microsoft Entra ID Conditional Access block in Claude Code**

A Conditional Access policy in Microsoft Entra ID, when that is your GitHub organization's identity provider, can stop Claude Code from creating a cloud session with a command such as `/autofix-pr`. Claude Code then shows:

```text
Your GitHub organization's identity provider (Microsoft Entra ID) has a Conditional Access policy that is blocking Claude. Ask your GitHub Enterprise or Entra ID admin to allow Claude in that policy.
```

Take the request to your GitHub Enterprise or Microsoft Entra ID administrator, and run the command again after the policy allows Claude.